The `response_format` field requests schema-shaped output in Claude's OpenAI SDK compatibility layer, and it accepts one form: type `json_schema` with `strict: true`. The schema is subject to the JSON Schema limitations of Claude's structured outputs feature. `json_object`, `text` and all other values return a 400 error. Because `response_format.json_schema.description` is ignored, descriptive text should be written in a `description` placed inside `schema`.